# Test plan: behaviors a fake Managed Agents memory client must reproduce

Unit tests often swap the Python SDK client for a hand-written fake. For memory stores in Claude Managed Agents (beta), a fake that is too permissive lets bugs through. Four behaviors are worth encoding. A memory version is the immutable record that each mutation to a memory creates.

**1. Call signatures.** The three version calls don't share an argument order, and the fake should insist on the real one:

```python
client.beta.memory_stores.memory_versions.list(store.id, memory_id=mem.id)
client.beta.memory_stores.memory_versions.retrieve(version_id, memory_store_id=store.id)
client.beta.memory_stores.memory_versions.redact(version_id, memory_store_id=store.id)
```

The store ID is positional only in `list`. In the other two, the version ID comes first and the store is a keyword.

**2. Ordering and filtering.** Version history comes back newest first and covers the store, with `memory_id` restricting it to a single memory. Seed two memories, then confirm that this audit loop prints entries for `mem` alone, latest at the top:

```python
versions = client.beta.memory_stores.memory_versions.list(store.id, memory_id=mem.id)
for version in versions:
    print(f"{version.id}: {version.operation}")
```

**3. Redaction of the head.** Redaction scrubs a version's content and applies to historical versions only. The fake should refuse a version that is the current head of a live memory, and accept that version once a newer one has been written or the memory has been deleted. Any routine for scrubbing a leaked secret from a live memory has to follow that sequence.

**4. A full store.** With 10,000 memories present, creating another through `POST /v1/memory_stores/{memory_store_id}/memories` fails, as does `ant beta:memory-stores:memories create` from the CLI. On the real platform, the agent's file writes to unmapped paths fail as well. Reads and edits of existing memories continue to succeed, so the fake should block creation and nothing else.